Five strings are possible where the Claude API's Plugin Marketplaces endpoints express the source of a plugin marketplace. In alphabetical order they are `"directory"`, `"github"`, `"gitlab"`, `"manual"` and `"public_git"`. A value is one of these five, and the type that holds it is named `PluginMarketplaceSource`.